The first draft of a trail-race results script does three things: it installs a charting library, downloads finisher times from the timing vendor's server, and plots them. The developer plans to bundle it with instructions so that Claude can build results booklets through the Claude API.

An Agent Skill is the right container for instructions plus scripts, but on the Claude API it runs under three constraints:

- **No network access.** The Skill cannot reach the internet or make external API calls.
- **No runtime package installation.** Only pre-installed packages are available, and new ones cannot be installed during execution.
- **Pre-configured dependencies only.** The code execution tool documentation lists the available packages.

The first two steps of the draft break these rules. The developer moves the download into the race app's own backend, which passes the times along in the request, and rewrites the plotting around a package from the list.